Some time after a user logs in with a Claude account, the developer's app may want a fresh ID token, for example to confirm that the user's access is still in place. Getting new tokens depends on what the app asked for in the sign-in, and asking creates a sign-in connection that the user or the developer can end. In Sign in with Claude (beta), the thing to ask for is offline access.